**Trust and human oversight in Thomson Reuters' use of Claude**

Legal, tax, accounting and compliance professionals rely on the software and research tools that Thomson Reuters builds. One of them, the AI-powered platform CoCounsel, had recently crossed one million users at the time of Anthropic's Q&A with the company's CTO, Joel Hron, which by Anthropic's description made it one of the most widely adopted AI tools in professional services. Hron told Anthropic that trust is foundational for the company, in customer-facing products and internally alike.

The first layer of that trust, in Hron's account, comes from Claude Enterprise. He credited it with giving the company confidence in data isolation, security controls and administrative oversight, and with providing the security posture, administrative controls and reliability that a global enterprise environment needs.

A second layer is the company's own governance of Cowork, the Anthropic product in which Claude completes tasks autonomously on a user's files. Thomson Reuters applied its usual method for a significant capability: structured evaluation, a limited rollout and clear governance expectations. It reinforces least-privilege access through approved connectors, maintains strong data handling standards and expects human validation for consequential outputs. The company also gives Anthropic enterprise feedback through an active partnership. "Governance is not an afterthought. It is part of adoption," Hron said.

Human validation fits Hron's broader view of what Cowork does to work. He saw it less as a replacement for people than as a shift in where they spend judgment, a role that "moves up the stack." He put it more concretely as well: "The human role becomes validation, refinement, and decision-making. Not repetitive rework."